retrospective is the skill in the Rootly plugin for Claude that prepares a Rootly post-incident review. The review it prepares contains sourced metadata, a timeline, impact evidence, facilitation questions, and action proposals. The skill is meant for retrospectives and for incident action-item reviews, and the /action slash command in the same plugin is an alias for it.